A bike-parts retailer's Claude assistant answers stock questions by querying the warehouse database. The same test question passed on Monday and failed on Thursday because inventory had changed in between.

When a flow depends on live external state, such as a database, a search index or a customer's private documents, its eval needs fixtures or a test instance to be reproducible. An eval here means test inputs, a way to run the app on them, and a way to grade the outputs. For this retailer, a test instance of the warehouse database with fixed contents would let a test question meet the same data on each run.

The developer should find out at the very start whether fixtures or a test instance exist, because the answer shapes everything downstream in the eval's design.